Fleet management is the infrastructure Spotify built to apply code and configuration changes automatically across its code base. In its original form, Niklas Gustavsson told Boris Cherny, it merged "millions and millions" of pull requests, all of which relied on deterministic scripts using traditional static analysis such as AST (abstract syntax tree) transformation. Gustavsson, Spotify's Chief Architect and VP of Engineering, said the approach reached a ceiling fairly quickly on how complex a change it could make. His explanation was that "code has an enormous API surface."